# Comparison: Public and Private Market Connectors in Claude for Financial Advisors

Several connectors in Anthropic's Claude for Financial Advisors deal with private markets or alternative investments, alone or alongside public holdings. A connector gives Claude access to a provider's data and tools. The table sets five of them beside FactSet, whose content serves research into companies and securities.

| Connector | What it brings into Claude | What advisors or firms can do |
|---|---|---|
| Addepar | Investment intelligence | Get governed access to portfolio data, analytics and workflows across public and private markets |
| BlackRock | Portfolio construction expertise, model portfolios and institutional analytics, through Advisor Center | Deliver holistic advice across public and private markets |
| CAIS | Its alternative investment platform | Query fund data, review manager and fund performance, see a client's public and private holdings together |
| iCapital | A client's alternative investment holdings | View NAV (net asset value), commitments, unfunded capital, recent capital activity and performance |
| MSCI | Proprietary data and analytics | Assess investment options across public and private markets, monitor performance, evaluate rebalancing opportunities |
| FactSet | Multi-asset class content: funds and ETFs, news, company fundamentals, analyst estimates, market data | Research the companies and securities in a client's portfolio |

CAIS and iCapital are the two connectors here built around alternative investments, and their emphasis differs. CAIS opens a platform where fund data and manager performance can be examined. iCapital begins with what a particular client holds, including commitments and unfunded capital, and helps relate those insights to the client's broader portfolio.

Addepar, BlackRock and MSCI are each described as spanning public and private markets. Addepar's description is the one that specifies governed access, BlackRock's runs through Advisor Center, and MSCI's names wealth firms as the users.